A film festival needs one finished program file built from hundreds of submission forms. The developer's current loop inspects the agent's output, sends "try again" whenever a column is missing, and repeats until the file looks right.

Claude Managed Agents has that loop built in. When a job is one deliverable, the default kickoff event for the session is `user.define_outcome` together with a rubric, a set of explicit criteria that can each be graded independently. The harness then iterates and grades until the rubric passes. For the festival, a useful criterion is "a CSV with a numeric `runtime` column per film", which is checkable in a way that "a good program" is not.

The alternative kickoff is `user.message`. A session starts with one of the two events and never with both, so this one uses `user.define_outcome` alone.